**Q: I removed a tenant admin in Claude for Government. Can I assume the API keys tied to him are dead now?**

Don't assume that. In Claude for Government, any admin API key that a removed tenant administrator created or was given keeps working until you revoke it. Clicking **Remove** on the Admins page ends his access to the tenant admin portal immediately, but it doesn't disable those keys.

Treat revocation as its own step, and cover both groups: the admin API keys he created himself, and the ones that someone else gave to him. Until you revoke a key that should no longer be in use, it remains valid.